A materials engineer traced a failure to a bad lot from one vendor. With the vendor's name taken out, the explanation in the customer's copy no longer makes sense, and he does not know whether to put the name back.

The root-cause-capa skill in Anthropic's Claude for Manufacturing plugin has a rule for this: "Do not redact into incoherence." If removing the supplier's identity leaves section D4 of the 8D problem-solving report unreadable, the skill tells Claude to say so in the redaction diff (the side-by-side list of changes) and to let the quality owner decide.

There is more than one possible answer. Sometimes the customer is told that a material supplier is implicated without being told which one. Sometimes the contract requires the name. The skill states that this choice is the quality owner's call and not the skill's.